A podcast producer records panel webinars on Zoom and notices that audio sometimes stops arriving for a moment. She wants the saved file to play straight through.

The audio recording example in the RTMS skill of the Zoom plugin (anthropics/knowledge-work-plugins) fills such gaps with silence for continuous playback. Inside `client.onAudioData`, it subtracts the previous chunk's timestamp from the current one. If the difference is 500 ms or more, it writes silent frames first and the new buffer afterward. `MS_PER_FRAME` is 20, so each silent frame lasts 20 ms, and `generateSilentFrame` is the example's helper that produces one.

```javascript
if (lastTimestamp !== null) {
  const gap = timestamp - lastTimestamp;
  if (gap >= 500) {
    const silentFrames = Math.floor(gap / MS_PER_FRAME);
    for (let i = 0; i < silentFrames; i++) {
      audioStream.write(generateSilentFrame(MS_PER_FRAME));
    }
  }
}
lastTimestamp = timestamp;
audioStream.write(buffer);
```

An 800 ms gap yields 40 silent frames. A gap under 500 ms is left unfilled.